An IT director at a biotech company has approval to start using AI, and two requests are on his desk: staff want to know where they can reach the assistant, and a group of engineers who build tooling for scientists and regulatory staff want help with their workflows. Anthropic's Enterprise AI Transformation Guide for Life Sciences addresses both. It points life sciences organizations to three ways of accessing Claude: Claude for Microsoft 365, Claude Cowork and Claude Code. For the engineers, the guide singles out one of the three, recommending Claude Code "to accelerate scientific and regulatory engineering workflows." The director can therefore share all three access points with staff and direct the engineering group to Claude Code first. The guide also refers organizations to enterprise documentation and safety guidelines at docs.anthropic.com and the Trust Center.